**400 error: token must be redeemed by continuing the partial response**

If a Claude API retry that repeats the refused request's body exactly fails with a 400 saying the token must be redeemed by continuing the partial response, change how the retry is built. Add one `assistant` message to the same body, containing the partial text (trailing whitespace stripped from the final text block) and the paired server-tool blocks from before the refusal. This is the appended-assistant form. It is the only accepted redemption for a beta `fallback_credit_token` issued mid-server-tool-loop when the partial content could be continued.